vendor-ai-review, a skill in the ai-governance-legal plugin of Anthropic's claude-for-legal repository, handles an unconfigured setup by telling Claude to offer two choices. This applies when the practice profile, the plugin's CLAUDE.md file, still contains `[PLACEHOLDER]`. The user can configure the profile with the command below, which the skill describes as taking 2 minutes:

```
/ai-governance-legal:cold-start-interview
```

Alternatively, the user can say "provisional" and get a review against generic defaults.